**Q: A teammate told me any of us can flip our Claude OAuth app over to RS256. True? And is it a one-way change?**

Neither is right. Changing the algorithm for a Sign in with Claude app (the feature is in beta) requires the Admin role in your Claude Console organization, and the change is reversible. An Admin does this:

1. Open the app from the OAuth apps page at https://platform.claude.com/customers/oauth-apps.
2. Go to the **Settings** tab.
3. Set **ID token signing algorithm** to **RS256**.
4. Click **Save changes**.

To return to the default, set **ID token signing algorithm** to **ES256**. The switch to RS256 takes effect within 2 minutes, and an ID token might use either algorithm until then.